Text and images in, text out: a verified organization can send both kinds of input to Anthropic's model for defensive cybersecurity work and receive a written response. Up to 128K tokens can come back from a synchronous Messages API request, and the context window holds 1M tokens. These limits and modalities belong to Claude Mythos 5 (`claude-mythos-5` on the Claude API).